**What exactly counts as "modified" in a memory's history?**

A memory version in Claude Managed Agents, the immutable snapshot written whenever a memory changes, gets `operation` `"modified"` from two sources. The first is `memories.update` called by your application, whether it changes `content`, changes `path` (a rename), or changes both. The second is the agent itself: a store attached to a session is mounted in the container as a directory, and an agent-side write to that mount is recorded as `"modified"` as well. This Python SDK rename, on existing `mem` and `store` objects, produces such a version even though the text is untouched:

```python
client.beta.memory_stores.memories.update(
    mem.id,
    memory_store_id=store.id,
    path="/archive/2026_q1_formatting.md",
)
```

Memory stores are in public beta.